**Q: I write a casual newsletter for my running club, and Claude's drafts sound like office memos. Is it stuck with that voice?**

It isn't. Claude defaults to a helpful, professional tone, which may not match what you need, and you can change it in your prompt. One way is to describe the tone in plain language. For your newsletter, "Make this more conversational" would fit, while a different piece might call for "This should sound authoritative and formal." Another way is to give Claude an example of writing in the style you want, such as a past issue of the newsletter whose voice you were happy with.